Admin permissions on Claude Enterprise custom roles can't grant or revoke the built-in Owner, Admin, or Primary Owner roles. Owner access, the beta permission that gives a custom role an Owner's admin permissions, is an exception for two of the three: it can grant or revoke Owner and Admin. On the Members page, changing another Owner's role or removing that Owner is limited to Owners, Primary Owners, and members with Owner access.